**MIT or Apache: which terms cover the Claude Platform CLI**

Some code in Anthropic's official Claude Platform CLI still carries the MIT License. That applies to third-party contributions merged before the project changed licenses, and to any version released ahead of the change. Apart from those cases, the project's license is the Apache License, Version 2.0. The project in question is `ant`, published as `anthropics/anthropic-cli`.